Not every 500-range or 429 failure should be resent. Picture a Claude Enterprise script that gets a 503 while deleting a project in claude.ai's new projects experience. Before backing off and trying again, it has to look at the response headers, because one of them overrides the usual retry for that status. If the Compliance API's Delete project response includes `x-should-retry: false`, the script must not send the call again.